A mobile developer joins a company that runs a third-party (3P) deployment of Claude Desktop. In the standard app at her last job, Claude could read a failing build straight from the terminal. Here she copies the error text into the chat, and she can't find the panel for browsing files.

Her installation probably predates v1.37937.0. That release, dated 2026-08-25, brought several Code tab features from the standard app to 3P deployments. It added the Files panel with Show in Files, and emoji autocomplete and inline prompt suggestions in the composer, the box where messages are typed. It added interactive MCP app widgets in the conversation. It also let Claude read output from the integrated terminal panel, which ends the copying. She should check her version and ask IT for v1.37937.0 or later.